`Model.CLAUDE_OPUS_4_8` turning into `Model.CLAUDE_OPUS_5_5` shows that an automated Claude model upgrade reaches typed SDK constants too. Ahead of any such edit, each file is placed in one of three classes: opaque string reference, model definer or caller. The swap applies across all supported languages, which are Python, TypeScript, C#, Go, Java, PHP, Ruby and cURL. It is the model ID step of `/claude-api migrate`, a subcommand of the `claude-api` Agent Skill.